"Workflow run" is the Claude Managed Agents term for a background job in which an agent runs many agents, with the work organized in phases. The feature that provides these runs is dynamic workflows, and it is on for every team. An individual agent is configured for it through `multiagent`:

```
multiagent: {type: "multiagent_20261001", workflows: {type: "enabled"}}
```

A line in the system prompt then says when the agent should start a run.